Half of the job loop for an orchard cooperative's harvest-planning agent is defensive code. One branch inspects what kind of job arrived, and a comment worries about who sends the stop signal afterwards.

Both concerns are already covered by `handle_item`, the Claude Managed Agents SDK call that services one already-claimed work item in a self-hosted sandbox (an environment whose tools run on your infrastructure). First, it force-stops the work item itself, so the poller that claims items runs with `auto_stop=False`. Second, it skips non-session work items, so the loop needs no `work.data.type` check. In Python, the drain after a webhook reduces to:

```python
async for work in client.beta.environments.work.poller(
    environment_id=environment_id,
    environment_key=environment_key,
    block_ms=None,
    reclaim_older_than_ms=2000,
    drain=True,
    auto_stop=False,
):
    await client.beta.environments.work.worker(workdir="/workspace").handle_item(
        work_id=work.id,
        environment_id=environment_id,
        session_id=work.data.id,
        environment_key=environment_key,
        work_secret=work.secret,
    )
```